A logistics company sends Claude's page reads through its own fetch server, yet the administrator finds that some staff still fetch pages directly. In Claude Desktop on third-party (3P), `"replacesBuiltinTools": { "WebFetch": "fetch_page" }` in a `managedMcpServers` entry should be paired with `"WebFetch"` in `disabledBuiltinTools`.

The two settings don't conflict, because sessions that use the company's tool keep Web Fetch despite that entry. It removes Web Fetch only where Claude would otherwise fetch pages directly. That covers Claude Desktop versions that ignore the key, Claude Code in the terminal when it follows the Enterprise Admin Console settings, and users whose permission policy leaves the server out. He also reviews each permission policy, since one that sets its own `disabledBuiltinTools` must list `"WebFetch"` as well.